**Q: Which feeds cover the FCC, labor and cybersecurity, and do any need a key?**

None of these needs a key. The reg-feed-watcher source catalog in Anthropic's regulatory-legal plugin lists four such US federal primary entries, meaning feeds from the regulators themselves, with URLs verified as of May 2026.

The FCC Daily Digest delivers orders and notices by RSS and email, and ECFS docket-specific feeds also exist. DOL News Releases RSS at `https://www.dol.gov/rss/releases.xml` carries wage/hour, OSHA, OFCCP and EBSA press releases. NIST Cybersecurity RSS is at `https://www.nist.gov/news-events/cybersecurity/rss.xml`. CISA publishes alerts and ICS advisories, and because it has multiple sub-feeds by content type, you should verify the feed URL on its page.